# Checklist: a computer doesn't report a finished Claude Enterprise migration

Use this list when your device-management script can't confirm that Claude Desktop has moved a user from the cloud provider to Claude Enterprise.

- [ ] **Version.** `history-import-status.json` (`schemaVersion` `1`) is written only by Claude Desktop 4.16336.0 and later.
- [ ] **Folder name.** The script reads `Claude`, the data folder of Claude Enterprise, and not `Claude-3p`.
- [ ] **User context.** Each user has a separate file, so a script running as root or SYSTEM must open each user's folder.
- [ ] **macOS and Linux paths.** These are `~/Library/Application Support/Claude/` and `~/.config/Claude/` respectively.
- [ ] **Windows paths.** The general location is `%APPDATA%\Claude\`. An install from Anthropic's MSIX installer uses `%LOCALAPPDATA%\Packages\Claude_pzs8sxrjxfjjc\LocalCache\Roaming\Claude\`, or `%LOCALAPPDATA%\Claude-Data\claude_pzs8sxrjxfjjc\` where Claude moved its data out of the package.
- [ ] **ID comparison.** Entries under `imports` give `account` and `organization` in lowercase.
- [ ] **Missing entry.** Claude creates an entry once a Claude account signs in to your organization in that operating system user account. With no entry for your organization ID, the sign-in hasn't happened, Anthropic has paused the migration, or a cause such as a missing policy key applies.
- [ ] **VM sandbox.** The migration waits while tasks in Claude Enterprise run only in the VM sandbox. The signs are no **Import** in **Settings > Privacy** and `Cowork is not in host-loop mode` in `main.log` whenever Claude opens. Unless your organization needs VM-only tasks, take `requireCoworkFullVmSandbox` out of the policy or profile, and have the user fully quit and reopen Claude. If you can't find the key, ask your Anthropic account team.